Three questions can be put to the Admin API about custom roles in a Claude Enterprise organization. Which roles exist is answered by `GET /v1/organizations/rbac_roles`. What one known role looks like is answered by `GET /v1/organizations/rbac_roles/{rbac_role_id}`, or `client.beta.organization.rbac_roles.retrieve(role_id)` in the Python SDK. What a role grants is answered by `GET /v1/organizations/rbac_roles/{rbac_role_id}/permissions`. This Python example, run with a `read:members` key, combines the first and third:

```python
import anthropic

client = anthropic.Anthropic()

for role in client.beta.organization.rbac_roles.list(limit=20):
    permissions = client.beta.organization.rbac_roles.permissions.list(
        role.id, limit=20
    )
    for permission in permissions:
        print(role.display_name, permission.action)
```